`inference.gateway.model_map` applies when a self-hosted Claude Managed Agents server uses the `gateway` provider. It maps each model ID that an agent can name to the ID that your model gateway expects. Quote every value. The server refuses any model that has no entry. This map is for a gateway with the `bedrock-invoke` format:

```yaml
inference:
  gateway:
    model_map:
      claude-opus-5-6: "us.anthropic.claude-opus-5-6"
      claude-sonnet-5: "us.anthropic.claude-sonnet-5"
```